A seed-catalog company routes its agent's stalled actions to staff. The developer wants routine sign-offs sent to the catalog editor and unexpected holds sent to an engineer, but both look alike in the queue.

On a Claude Managed Agents tool-use event, a top-level `evaluated_permission: "ask"` means that the call is paused for your approval. The `evaluation` object shows which of two causes applies:

```json
{ "type": "always_ask" }
{ "type": "auto", "evaluated_permission": { "type": "ask", "reason_code": "indeterminate" } }
```

The first is the routine case: the tool's resolved policy is `always_ask`. The second comes from the `auto` policy, where the server evaluates each call and here reached no determination. Routing on `evaluation.type` separates the queues. Both kinds of pause are answered with a `user.tool_confirmation` event:

```json
{ "type": "user.tool_confirmation", "tool_use_id": "sevt_abc123", "result": "allow" }
```